# Worked example: an administrator reviews Claude Code 2.1.247 and 2.1.248

Priya administers Claude Code for a company on self-serve Enterprise. She went through two releases and recorded a decision for each item that touched her organization.

**Custom tips.** Version 2.1.247 (August 26, 2026) extended the `spinnerTipsOverride` setting with `{id, text, cooldownSessions, priority}` entries, `tipsFile`, and `label`. These let an organization rotate its own tips alongside the built-in ones. Priya drafted a tip about requesting more usage.

**Limit requests.** The tip pointed to `/usage-credits`, which let members ask their admin for a higher usage limit. Version 2.1.248 (August 27, 2026) added it for self-serve Enterprise, Enterprise trials, and Enterprise organizations billed through AWS Marketplace, so her plan qualified.

**Feedback drafts.** With the `SendFeedback` tool from 2.1.247, Claude could draft a feedback report when something went wrong in a session. The user reviewed and sent it from `/feedback`. Priya left it on and noted that the `feedbackDrafts` setting turns it off.

**Sign-in enforcement.** She warned the help desk about one change in 2.1.247. Organization sign-in enforcement began to exit at start when the administrator's managed settings could not be read, even if host-supplied or per-user Windows registry settings existed.

**Analytics.** Also in 2.1.247, analytics stayed off from startup, and not merely after login, when managed settings forced gateway login or a custom OAuth deployment was configured. Her company used neither. She noted that 2.1.251 (August 28, 2026) stopped turning analytics off before sign-in solely because gateway login was forced.